Owen wrote a proposal for the Model Context Protocol (MCP), and the person running the relevant group closed it, saying it did not match the group's plans. He is unsure whether that was allowed and whether the decision is final.

SEP-2148, the MCP Contributor Ladder (created 2026-01-15, status Final), answers both questions. Working Group (WG) Leads may triage SEPs, the project's numbered proposals, within their scope area. That includes closing a SEP that does not fit the WG's roadmap, provided the Lead documents the rationale. Owen should look for that written rationale, and if he disagrees, he may appeal to Core Maintainers as the author. For his next proposal, he can ask either a WG Lead or a Maintainer to back it, since both may sponsor SEPs. SEP-2148 is preserved as a historical record of the accepted design.